A data engineer at a publishing house sends the same long manuscript to Claude once per passage and has marked it for reuse, but she cannot tell whether the reuse is happening. The Messages API response tells her directly. The Claude Cookbook guide "Enhancing RAG with Contextual Retrieval" (September 13, 2024) checks prompt caching in Python by printing four fields of `response.usage`, where `response` is the object returned by `client.messages.create`:

```python
print(f"Input tokens: {response.usage.input_tokens}")
print(f"Output tokens: {response.usage.output_tokens}")
print(f"Cache creation input tokens: {response.usage.cache_creation_input_tokens}")
print(f"Cache read input tokens: {response.usage.cache_read_input_tokens}")
```

`cache_creation_input_tokens` counts input tokens written to the cache, and `cache_read_input_tokens` counts those read from it. Both can be zero. The guide's single-chunk sample run printed 3412 input tokens, 76 output tokens, and 0 for both cache fields.